An analyst who needs an earnings transcript summarized, or who wants to pressure-test a thesis before a memo reaches the committee, can do that work conversationally from a browser, a desktop or a mobile device. Anthropic's financial industry guide uses both tasks to illustrate the chat interface for drafting, research and analysis where, it says, new users often begin. That interface is Claude Chat, the web and desktop app at Claude.ai.